# The `tool_choice` parameter

`tool_choice` is an optional Claude API parameter, of type `BetaToolChoice` on the beta `POST /v1/messages/count_tokens` endpoint, that says how the model should use the tools provided in the request. It covers four possibilities. The model can use a specific tool, use any available tool, decide by itself, or not use tools at all. The tools themselves are defined separately, in the `tools` parameter.